**Lab: add two members and a URL policy to a TypeScript browser driver**

**Goal.** Extend `MyBrowser`, a subclass of `BetaAbstractBrowserToolset20260801` from the TypeScript SDK's browser toolset (beta), so that Claude's browser use tool can capture and click a page. The class holds `backend`, your wrapper around a browser automation library.

**Step 1: declare the members.** Action members in TypeScript are `protected override async` and return Promises. The equivalent Python example uses plain `def` methods with the `Anthropic()` client.

```typescript
protected override async screenshot(
  ctx: BetaToolsetCallContext,
  input: BetaBrowserScreenshotInput
): Promise<BetaScreenshotResult> {
  return { data: await this.backend.pngBase64(input.tab_id), mediaType: "image/png" };
}

protected override async left_click(
  ctx: BetaToolsetCallContext,
  input: BetaBrowserLeftClickInput
): Promise<void> {
  await this.backend.click(input.target, input.tab_id);
}
```

The screenshot is base64 PNG data from the tab that Claude named. The click resolves to nothing, which Claude reads as "Clicked." An overridden `close` is declared differently: `override async close(): Promise<void>`, without `protected`.

**Step 2: check the spellings.** `left_click` and `tab_id` are wire-style names and keep their underscores. `mediaType` is a helper field and is camelCase, as are the options `urlPolicy`, `browserState` and `runToolsEagerly`.

**Step 3: attach a policy.** A URL policy vets the URL of a `navigate` call. It returns nothing to allow the URL and throws to refuse it. `isAllowed` stands for your own host and scheme check.

```typescript
import { type BetaURLContext, ToolError } from "@anthropic-ai/sdk/helpers/beta/toolsets";

function urlPolicy(ctx: BetaURLContext, url: string): void {
  if (!isAllowed(url)) {
    throw new ToolError(`blocked: ${url} is not on an allowed host`);
  }
}

const browser = new MyBrowser(backend, { urlPolicy });
```

**Caution.** With no policy, the SDK checks no URL. With one, a clicked link or a redirect can still lead the browser to loopback, link-local or private addresses.